**Q: Concrete examples of evaluator-optimizer workflows? What does the evaluator check in each?**

Anthropic gives three in "Common workflow patterns for AI agents—and when to use them" (March 5, 2026). In each, a generator agent produces the work and an evaluator agent reviews it so the generator can refine.

- **API documentation:** the generator writes the docs, and the evaluator checks completeness, clarity and accuracy against the codebase.
- **Customer communications:** the generator drafts an email, and the evaluator assesses its tone and policy compliance.
- **SQL queries:** the generator writes the query, and the evaluator looks for efficiency and security issues.